**For our HIPAA workload, I generate a Claude tool schema per request with an `enum` of that day's patient names so Claude can only pick valid ones. Strict mode is on. Any problem?**

Yes, that design has to change. With strict tool use (`strict: true`), protected health information (PHI) must not appear in any of these parts of a tool's `input_schema`:

- property names
- `enum` values
- `const` values
- `pattern` regular expressions

An `enum` of patient names falls directly under that rule. Compiled schemas are cached apart from message content and lack the same PHI protections. Use a generic field and supply the names in the prompt instead, as in this Python schema:

```python
"input_schema": {
    "type": "object",
    "properties": {"patient_name": {"type": "string"}},
    "required": ["patient_name"],
    "additionalProperties": False,
}
```